> Slow custom tools occasionally take down my whole Python listener at the moment I post the result. I thought results were always accepted?

They aren't. Claude Managed Agents (beta) can refuse a custom tool result that comes late, and the Python SDK raises `anthropic.BadRequestError` for it. Wrap your answer to each `agent.custom_tool_use` event so that one refusal doesn't end the loop:

```python
try:
    result = call_tool(event.name, event.input)
    client.beta.sessions.events.send(
        session_id,
        events=[
            {
                "type": "user.custom_tool_result",
                "custom_tool_use_id": event.id,
                "content": [{"type": "text", "text": result}],
            },
        ],
    )
except anthropic.BadRequestError as error:
    print(f"Answer to {event.name} refused: {error.message}")
```

Here `call_tool` is your own function, run only for calls that were allowed. Any `user.tool_confirmation` you send for the call belongs inside the same `try`. Log `error.message`, then continue reading the event stream.